A product manager at a sales-training firm is sketching a Zoom App. Coaches need a dashboard they can open outside calls, and they also need tools that appear during a live call. He wonders whether that means one app must be closed before the other part can run.

According to the zoom-apps-sdk skill of the Zoom plugin in Anthropic's knowledge-work-plugins repository, a single Zoom App can run two instances simultaneously. The main client instance, whose running context is `inMainClient`, is for settings and dashboards. The meeting instance, whose running context is `inMeeting`, is for in-meeting features.

For his design, the coaching dashboard belongs in the `inMainClient` instance and the live-call tools belong in the `inMeeting` instance. When the two need to share data, they pass it with the Zoom Apps SDK methods `connect()` and `postMessage()`.